`agent_archived_error` is what a Claude Managed Agents (beta) scheduled deployment records when a subagent of its agent has been archived. The next trigger writes a failed run with that error type and pauses the deployment. Recovery takes three steps. First, update the agent to remove or replace the subagent. Second, update the deployment with the same agent ID in `agent`, which moves it to the agent's latest version. Third, unpause it with `POST /v1/deployments/{deployment_id}/unpause`.